**How broad can a wildcard get in Claude Tag domain entries?**

*I'd like to open up everything under `.com` for one Bundle, or failing that, the whole internet. Possible?*

The first isn't possible, and the second is, under one condition. The Claude Tag API (beta, Claude Enterprise only) refuses a wildcard over a top-level domain, such as `*.com`. It also refuses names without a dot, such as `localhost`. A lone `*` matches every host, but it's accepted only in an allow entry where no other host is listed, so it can't appear in a block entry:

```json
{"match": {"hosts": ["*"]}, "action": {"type": "allow"}}
```

Read [Allow all hosts](https://claude.com/docs/claude-tag/admins/add-connections#allow-all-hosts) before you add such an entry.